An agent at a ski resort reads long lift-sensor logs with shell commands. Its developer runs everything on the resort's own hardware and is surprised to see steady outbound traffic during each run. She expected the work to stay local.

The traffic is normal for self-hosted Claude Managed Agents, where you host the service (the API, the agent loop and the storage) and the sandboxes. The model runs at Anthropic or at a provider that you choose. Each time the agent needs the model, your server sends the conversation so far to the configured inference provider, which is the Claude API by default. That conversation includes tool inputs and tool results, so log lines that a command printed travel with it. Hosting the service puts agents, sessions and session history in your storage. It does not keep conversations inside your network.